Interrupting an agent that has dynamic workflows turned on leaves its workflow runs unended in Claude Managed Agents (beta). The running agent stops when the client sends `user.interrupt`, and no run ends as a result. Information about the runs comes through the session's own stream, in the family of events named `workflow_run.*`.